Claude Fable 5.2 was measured against Claude Fable 5.1 on 463 of the 478 problems in Anthropic's SWE-bench Pro subset, those whose reference solutions also pass with no network access. At `high`, its Messages API default, Fable 5.2 solved 96.3% for $1.39 USD per solved task. Fable 5.1 at its default solved 92.4% for $1.17 USD. At `low`, Fable 5.2 solved 94.6% for $0.39 USD, which beats Fable 5.1's default for about a third of the cost. Subset scores are not comparable to the public leaderboard.